`JoinSessionConfig` is the object that a Flutter app creates before joining a Zoom Video SDK session. In the minimal shape given by the Zoom plugin for Claude (anthropics/knowledge-work-plugins), it sets five fields: `sessionName`, `token`, `userName`, `audioOptions` and `videoOptions`. The `token` field holds the Video SDK JWT, the session token signed by the backend.

```dart
final joinConfig = JoinSessionConfig(
  sessionName: 'my-session',
  token: '<VIDEO_SDK_JWT>',
  userName: 'Mobile User',
  audioOptions: {'connect': true, 'mute': true},
  videoOptions: {'localVideoOn': true},
);
```